**Q: A colleague says system messages in the middle of a Claude conversation are beta and I have to opt in with a header. True?**

No. The Claude API TypeScript SDK needs no beta header for mid-conversation system messages, which are `role: "system"` entries appended to `messages`. You send them through the regular `client.messages.create`:

```typescript
const response = await client.messages.create({
  model: MODEL_ID,
  max_tokens: 16000,
  messages: [
    { role: "user", content: "How do I read a JSON file?" },
    { role: "system", content: "Terse mode enabled - keep responses under 40 words." },
  ],
});
```

What decides availability is the model. `MODEL_ID` here stands for a model that supports the feature. An unsupported model returns a 400 with `role 'system' is not supported on this model`.